**I'm new to this. One region's bucket status says `failed`. Does that mean it's still trying?**

It has stopped trying. For Claude on Google Cloud's Agent Platform, the Claude API's beta Google-managed data controls report a customer-owned storage status for each region. `type: "failed"` (`BetaGoogleManagedStorageRegionFailed`) means the region gave up retrying verification before the configured Cloud Storage bucket passed. A region that is still verifying the bucket reads `pending` instead. To see why it failed, read the status object's `failed_checks`, which lists the checks that the last reported verification attempt failed. If the failed bucket was a replacement, `effective_bucket` still shows the previous bucket. Verification restarts only when you send the region a bucket again.